**Where geometry and image bytes belong in an MCP app**

Geometry, image bytes and similar blobs that only the in-chat widget uses should stay out of an MCP tool result, whose text size hosts cap. A separate tool serves them instead, and the widget requests them once it has mounted:

```js
const topo = await app.callServerTool({ name: "get-topojson", arguments: { level } });
```

The condition is that Claude itself has no need for the data. This pattern, built on `app.callServerTool`, is set out in the payload-budgeting reference of the `build-mcp-app` skill from the mcp-server-dev plugin in anthropics/claude-plugins-official.